Elena, an event planner, started installing Claude on her work PC, met a Windows box asking for administrator approval, and clicked No because she has no such password. The installer displayed a message and closed.

The message was "Administrator access is required to install Claude with full features." Claude Setup (ClaudeSetup.exe), the installer for Claude Desktop for Windows, shows it and exits when the administrator prompt is declined or the elevated install fails. Elevation matters because Windows registers the background service that runs Cowork's virtual machine only when Claude is installed with administrator privileges.

For full features, Elena can ask IT to run Claude Setup with administrator approval on her device, or to provision Claude machine-wide in system context with `Add-AppxProvisionedPackage`. Users who can't get administrator approval are offered the choice to install Claude without Cowork instead.